An organization with no credits left and no active billing method is missing a prerequisite for calling Claude from an Apple-platform app through the Foundation Models framework. Either one satisfies the requirement: an available credit balance or an active billing method. The charges land on the organization's Anthropic account, and the rates are standard API pricing. These terms apply to Claude for Foundation Models, the Swift package (in beta) that provides the integration.